Lacking a background in animation, Anthropic product designer Nate Parrott took a two-step route to producing a motion piece. Step one was asking Claude Design to construct a custom video editor for him, and step two was making the animation in that editor. The result is the intro animation shown to people when they sign up for Claude Design.